A wiki administrator is clearing outdated files out of Confluence. He needs to find them, check their details and remove them, and the download paths he gets back don't work when pasted into a request as they are.

The confluence-api skill in Anthropic's claude-tag-plugins repository covers each step. `GET /api/v2/attachments` lists all attachments he can see, with params that include `mediaType`, `filename` and `status`. `GET /api/v2/attachments/{id}` returns one file's metadata, including `downloadLink` / `_links.download`. Those paths are relative to the site's `/wiki` root, so `${CONFLUENCE_BASE}` (for example `https://your-domain.atlassian.net/wiki`) must be prepended. The reference marks the ad-hoc `/download/attachments/...` URLs as deprecated and prefers the v1 `.../download` endpoint.

To remove a file, he calls `DELETE /api/v2/attachments/{id}`, which moves it to trash and accepts a `purge` param.